The logs of a museum's exhibit-research assistant show something odd. One curator question produced more output in total than the cap set in the code, and nothing failed. The assistant uses `claude-opus-5-6` on the Claude API, with thinking and a tool that searches the collection catalog.

The explanation is how Claude Platform counts. A tool loop is a single assistant turn, which lasts until Claude delivers its full response, and each user message holding tool results continues it through another request. `max_tokens` is applied to every one of those requests separately:

```text
Request 1: [thinking] [tool_use: search_catalog]   max_tokens applies
Request 2: [thinking] [tool_use: search_catalog]   max_tokens applies again
Request 3: [thinking] [text: answer]               max_tokens applies again
```

The turn's total is therefore not bounded by `max_tokens`. When the developer wants Claude to have a target for the whole turn, a task budget provides it.